Page numbers and extra whitespace are the two things Anthropic's legal summarization example strips from a contract before the text goes into a prompt for Claude. The removal happens after the contents of the PDF have been extracted and converted to text. Extraction followed by cleaning makes up the data preparation stage, which is finished before any summarization request is sent to the Claude API.